On-Board Data Systems (OBDS), a developer of aircraft software, is a Bito customer featured in Anthropic's case study on Bito. The case study reports that in OBDS's first month using Bito, its engineering teams found 473 issues across 136,500 lines of reviewed code, and that the team accepted 22% of Bito's suggestions without modification.